**Can any Claude model advise any other in Managed Agents? I got a 400 when saving my agent.**

Pairings are restricted. In Claude Managed Agents (beta), the advisor, which is the model your agent consults mid-turn, has to reach a minimum capability level. Your agent's model also can't be more capable than the advisor, though two equally capable models are allowed. The model compatibility table of the Messages API advisor tool determines which pairs are valid.

Validation happens at three points. Saving an agent with a bad pair returns a 400 validation error, and creating a session does the same. A third check runs at the start of every consultation: if the pair has become invalid by then, that one consultation fails while the session carries on. Amazon Bedrock doesn't offer advisor models.